**Q: I already "evaluate" my Claude prompts. I read the reply and judge whether it feels right. Isn't that what prompt evaluation means?**

No, that is an informal check, and it still leaves you guessing. Prompt evaluation means automated testing that produces objective metrics on whether a prompt is effective. Its subject is measurement.

The two words that separate it from your current habit are "automated" and "objective." A testing process runs the prompt and reports metrics, so the verdict no longer rests on your impression of one reply. Prompt engineering, the craft of writing and improving the prompt, is how you make changes. Prompt evaluation is how you find out if the Claude prompt you ended up with really works.